**The page re-rendered and the click target is gone**

On a dynamic site, the element Claude meant to click may not be findable by the time your browser automation looks it up. A helpful reply says which identifier failed and what to do about it: `Error: ref_3 is stale or not found on the current page. Re-read the page to get fresh references.` Sent with `is_error: true` and `"toolset_name": "browser"`, this is the stale or unknown element reference error of the browser use tool on the Claude API (`browser_toolset_20260801`).